A financial analyst receives a replacement laptop and has been pasting old conversations into new chats by hand. His company uses Claude Desktop on third-party (3P), which has an import feature that replaces this workaround.

Once an administrator turns on `enabled` under `claudeAiImport`, he can import three things: an export file from another device, a claude.ai data export, and earlier sessions on the device. For his case, he imports the zip file that he exported on the old laptop.

Claude Desktop can't verify who made an export file, so it asks him to confirm that the file is his own. If he doesn't confirm, the import brings in only the sessions, along with the projects and attached files that they use. He should import only exports that he made himself.